`AnthropicClient`, the C# SDK's client for the Claude API, has two construction forms. Plain `new()` resolves credentials from the environment: `ANTHROPIC_API_KEY`, `ANTHROPIC_AUTH_TOKEN` or an `ant auth login` profile. It is the preferred form for local development. The form that sets `ApiKey` is only for cases where a specific key must be injected. Neither form should contain a hardcoded key.

```csharp
using Anthropic;

AnthropicClient defaultClient = new();

AnthropicClient injectedClient = new() {
    ApiKey = Environment.GetEnvironmentVariable("MY_API_KEY") ?? throw new Exception("MY_API_KEY is not set")
};
```